**Q: We're sizing buffers for Zoom raw video at a couple of resolutions. I worked out that a 1080p I420 frame should be 3,110,400 bytes. Did I get that right, and what's the number for 360p?**

Your figure is right. The buffer table in the Zoom plugin's Raw Video Capture example for the Windows Video SDK lists a 1080p (1920×1080) YUV420 frame at 3,110,400 bytes. Its Y (luminance) buffer is 2,073,600 bytes, and its U and V (chrominance) buffers are 518,400 bytes each. A 360p (640×360) frame totals 345,600 bytes, made up of a 230,400-byte Y buffer and U and V buffers of 57,600 bytes each. Both totals follow the I420 rule of width × height × 1.5 bytes.